**My code treats anything but 200 as a failure, and the Claude Platform OAuth PAR endpoint gives me 201. Did it work? What now?**

It worked. In Claude Platform OAuth (beta), the pushed authorization request (PAR) endpoint, `https://auth.claude.com/v1/oauth/par`, answers with HTTP 201. The response contains `request_uri` and `expires_in`.

Next, send the person's browser to the authorization endpoint, which is the approval page. Include only two parameters: your OAuth app's `client_id` and the `request_uri` that the PAR endpoint returned.

```
https://auth.claude.com/oauth/authorize?client_id=<client ID>&request_uri=<value from PAR>
```

The other authorization parameters went in the PAR body and stay off this URL.